To see when single sign-on enforcement changed in a Claude Enterprise organization, look in the audit logs for `org_sso_toggled` and read its `sso_enforced` value. Activating, deactivating or deleting an SSO connection is logged against the `sso_connection` entity as `org_sso_connection_activated`, `org_sso_connection_deactivated` or `org_sso_connection_deleted`. Beginning an attempt to add SSO writes `org_sso_add_initiated`. Switching JIT provisioning on or off writes `org_jit_toggled`, whose `jit_provisioning_enabled` value tells whether the feature is enabled.